A stack update or a second stack may seem like the natural fix after Anthropic's access to a bucket disappears. Avoid both, and don't delete the stack either. In the Enterprise Frontier Safeguards (EFS) beta, Anthropic's access to a customer-owned Amazon S3 bucket comes back when the IAM roles are restored precisely to their earlier state. Terraform and your own tooling each have their own method for that. If the roles came from CloudFormation, the action to take is contacting your Anthropic account team right away.